Looking up PubMed or UniProt, connecting to a cluster over SSH, running the Reviewer to check Claude's work, and opening interactive viewers follow one shared set of rules in two kinds of organization using Claude Science (beta) in Cowork. One kind has zero data retention for Claude Code. The other is a Team or Enterprise organization that has left **Chat and Cowork unified** turned off. Steps learned for either case, such as selecting **Review** in a task's side panel or **Add compute** under **Remote compute**, carry over to the other.